**Q: Our Claude Managed Agents agent already has skills attached through the Skills API. If I mount a repo that has its own skills, does one set replace the other?**

Neither set is replaced. The two mechanisms coexist on one session, and both kinds appear in the agent's list of skills. Skills API skills are uploaded and attached on the agent with `skills=[{"type": "custom", "skill_id": ...}]`. Repository skills come from the root `.claude/skills/` directory of a mounted GitHub repository, are discovered at session start, and need no upload and no `skills` field.

One condition applies to the repository side: those skills are discovered only on Anthropic-hosted (`anthropic_cloud`) environments, as self-hosted sandboxes don't clone GitHub repositories. Managed Agents runs under the `managed-agents-2026-04-01` beta.